**`forceLoginOrgUUID` in the Claude Code HIPAA settings example**

`forceLoginOrgUUID` ships with a placeholder value in the HIPAA settings example from the anthropics/claude-code GitHub repository. The first numbered edit before deployment is to replace that placeholder with the organization's ID. Until the value matches, Claude Code exits at startup for every claude.ai sign-in under the deployed `managed-settings.json`.